An analysis that depends on GO.db or another Bioconductor data package won't work yet when Claude Science runs code on your own computer. Other packages from Bioconductor, CRAN, conda, and Python can be installed by Claude as the task requires, with downloads allowed once **Use the internet while making files** is turned on (some accounts call it **Allow network egress**). Python and R include common packages, and R itself downloads on first use. Running code directly on Windows is an exception, since conda packages and Claude Science's built-in R aren't working there yet.